**Glossary: terms from League's work with Claude**

League is a healthcare software company whose leaders used several distinctive terms in Anthropic's customer Q&A. Each entry names the speaker.

**Bets.** League's name for the unit on which its whole R&D process now runs, according to CEO and Co-founder Dan Galperin. A small team takes an ambitious idea that League would previously have ruled out as taking too long and builds it out over two or three weeks. The team returns with a working prototype that League can put in front of the market.

**Manager of agents.** The role that Galperin expected everyone on League's team to hold by mid-year, as he told the company conference in January. He had seen what was released in December as a massive step function in the ability to agentically create and solve problems. The change arrived around March, he said, much sooner than he had forecast.

**Closing the loop.** Galperin's description of the hardest problem League's engineers have handed Claude. An internal system scores the AI agents built into League's member experiences, but improving a badly scoring agent meant an engineer rewriting its prompt by hand and guessing. The team built something with Claude that reads the scores and rewrites the prompt itself, so a failing agent now has its prompt rewritten automatically.

**Swarm.** League's own orchestration layer, built on Claude Code, through which engineers can run fifty agents at once on one problem. Jordan Christensen, SVP of Data and AI Engineering, said none of the agents' work ships until an engineer reviews it and signs off.